Either party to a skill-name clash can give way in Claude Enterprise. If the organization skill should stay, send the Plugins API an upload or version from which any skill of the conflicting name is gone. If the library-marketplace plugin should keep its skill, remove the organization skill in claude.ai. The name at issue is reported in `details.skill_name`, on a 409 response whose `error_code` is `skill_name_taken`.